The `anthropic.messages.create` span that the Anthropic SDK emits for a streamed request has two ways to end: your code reads the stream to its last event, or your code closes the stream. A span is OpenTelemetry's record of one operation. If neither of those things happens, the span stays open. Code that exits its read loop partway through a Claude response therefore needs to close the stream explicitly. When a stream's SDK span never ends, look for a stream that was abandoned without being closed.